Region decides which address a user enters when connecting Claude to this patent platform. Someone in Europe adds `https://app.eu.deepip.ai/mcp` as a custom connector in Claude, while someone in the United States adds `https://app.deepip.ai/mcp`. Both are MCP URLs for DeepIP, the AI patent intelligence platform, and after adding the matching one the user finishes setup by signing in with a DeepIP account.